`get_llm_text()` is the function in Anthropic's Python legal summarization example that turns a PDF into clean text for Claude. It reads the file with `pypdf.PdfReader`, joins the text of all pages with newlines, removes page numbers, and then collapses extra whitespace.

```python
import re

import pypdf


def get_llm_text(pdf_file):
    reader = pypdf.PdfReader(pdf_file)
    text = "\n".join([page.extract_text() for page in reader.pages])

    # Remove page numbers
    text = re.sub(r"\n\s*\d+\s*\n", "\n", text)

    # Remove extra whitespace
    text = re.sub(r"\s+", " ", text)

    return text
```